Matching invitation events by email address had turned a developer's dashboard into a tangle. He was trying to show, for each outside guest invited to a Claude artifact, when the invitation went out, when it was taken up, changed or withdrawn. The Compliance API activity feed (`GET /v1/compliance/activities`) offers a cleaner key. Every `claude_artifact_invite_created` activity carries a `claude_artifact_invite_id`, and that same ID shows up on the `claude_artifact_invite_accepted`, `claude_artifact_invite_role_updated` and `claude_artifact_invite_revoked` activities for that invitation. Grouping on it yields one timeline per invitation.

Inviting the same address again later also reuses the ID, so a second created activity can join an existing timeline. There is one exception: if the invitation was accepted with an account that has a different address, a re-invitation does not keep the ID, and his code should not assume that it will.